Claude Security, Anthropic's vulnerability scanning product, is one of three paths by which Anthropic said organizations can adopt Claude's security capabilities. The first is to use Claude Security directly. The second is to get the capabilities embedded in a security platform that the organization trusts. The third is to have a services team guide the rollout. Anthropic said organizations can take whichever path fits how they already operate.